**Am I right that MCP is the part that helps Claude connect to old industrial systems in the IFS Nexus Black story?**

You are. MCP stands for Model Context Protocol, which Anthropic built and open-sourced. Anthropic's customer story on IFS Nexus Black, which makes AI-powered software for industrial companies, says the protocol makes connections between systems easier. That includes legacy infrastructure, which has traditionally been challenging to integrate. The effect, according to the story, is that Claude can bridge the data silos that have long complicated industrial operations. IFS Nexus Black's flagship product is Resolve, an AI assistant for engineers that is built on Claude.